# Migration note: moving the advisor from Claude Opus 4.8 to `claude-opus-5-6`

**Scope.** A service calls the Claude Messages API with `claude-sonnet-5` as the executor (the model doing the work) and the beta advisor tool (header `advisor-tool-2026-03-01`), which gives it mid-task guidance from a second model. The tool's `model` field changes from `claude-opus-4-8` to `claude-opus-5-6`.

**What changes in responses.** The advisor model determines the format of the advice. Five advisors answer in plaintext, with `content.type` set to `advisor_result` and the advice in `text`: Claude Opus 4.8, Claude Opus 4.7, Claude Opus 4.6, Claude Sonnet 5 and Claude Sonnet 4.6. All others, including the new one, answer in encrypted form:

```json
{
  "type": "advisor_tool_result",
  "tool_use_id": "srvtoolu_abc123",
  "content": {"type": "advisor_redacted_result", "encrypted_content": "..."}
}
```

**What stays the same.** The service keeps returning result blocks untouched in later requests. The server decrypts the advice so that the executor can use it.

**What is lost.** The service's debug view can no longer display the advice. Readable advice requires an advisor from the plaintext group that the executor also accepts. Note this before any later executor change as well, because some executors pair only with advisors that encrypt their advice.

**Conversations already in progress.** If the change reaches an open conversation, its history can hold `advisor_result` blocks from before the switch and `advisor_redacted_result` blocks from after it, so every code path must accept both. Swapping the advisor model is also an edit to `tools`. Where a conversation contains thinking blocks, check the multi-turn rules for editing `tools` before switching.